What fast mode accelerates on Claude Platform is output tokens per second (OTPS), the rate at which a supported model such as Claude Opus 5.5 produces its response. Time to first token (TTFT), the wait before any output appears, is outside its benefit. Fast mode works together with streaming messages, and streaming is where the OTPS gain is easiest to see. The gain reaches up to 2.5x compared with standard speed.